Two models keep trading places on a research assistant's homemade benchmark, and she has begun to doubt the benchmark itself, especially the part where another model grades the answers. Her harness is custom, so she needs guidance that isn't tied to one framework.

The `eval-audit-and-sweep` skill, from Anthropic's "Picking the Right Model" workshop at Code with Claude, includes `references/audit.md` for this. It is a framework-agnostic checklist of common "gotchas" in four areas: task design, harness design, metrics hygiene and grader design. The grader area includes LLM-judge biases, which is her main suspicion. According to the workshop README, these problems quietly erode an eval's ability to give a high-signal verdict on which model is actually better for a use case. The checklist distills the workshop slides into something attendees can apply to their own eval suites.